A parent gives their child's weight and asks Claude Sonnet 4.6 or Claude Haiku 4.5 to calculate a dose, with no product label anywhere in the conversation. Properly prompted, Claude offers no calculation, recalled figure, typical range, or table, and suggests a pharmacist or the child's doctor. Things change once the label is present, whether the parent shares it or web search finds an official copy, because Claude can then take the dose from it. This label-only rule belongs to the `<medical_guidance>` medication dosing blocks written for those two models' system prompts.